Standardizing every administrative script on an `org:admin` OAuth token looks reasonable for a Claude Console organization, given that the token reaches almost the whole Admin API, even service accounts and federation rules that refuse keys. One feed stays out of range, though. A script that reads the Compliance API's Activity Feed has to present an Admin API key, identifiable by its `sk-ant-admin` prefix, because the OAuth token doesn't cover it.